**Does Tessera AI's map cover systems like SAP, Oracle and Workday together?**

Yes. Tessera AI, a Claude-powered product on the Claude Marketplace, provides one living map that spans SAP, Oracle, Workday and more. Four kinds of material go into it: code, configuration, master data and transactions. The listing presents this under the heading "See your whole estate," with the point that a company looks at a single map rather than a separate view for each system. The three named systems are followed by "and more," so SAP, Oracle and Workday are examples of the coverage rather than the complete list.